Organizations on Claude Platform on AWS cannot set workspace rate limits with the Rate Limits API. Where the feature is available, an administrator with Admin API credentials changes one rate limit group (for example, a model group) on one workspace per request, so covering three workspaces takes three requests. Each of those requests is a `POST` to `/v1/organizations/workspaces/{workspace_id}/rate_limits/{rate_limit_id}`, and it can either set a limit or clear one.